A summary, in a customer-owned Amazon S3 bucket for Enterprise Frontier Safeguards (EFS, beta), expires after 28 days if that comes sooner than `ReviewExpiryDays`, the setting for how many days pass before Safety Case files and your team's responses expire. A summary's earlier version remains for at most 3 days. Other files that expire, are replaced, or are deleted stay as an earlier version for the `ReviewExpiryDays` number of days over again.